**A forum post claimed that schema-enforced tool calls on Claude are off limits under HIPAA. Is that accurate?**

The post is mistaken. Strict tool use, which you turn on by setting `strict: true` on a tool definition so that Claude's tool inputs follow your JSON Schema, is HIPAA eligible on the Claude API. The eligibility carries one condition: protected health information (PHI) must not be included anywhere in the tool schema definitions. The reason is that the API caches compiled schemas apart from message content, and those cached schemas lack the PHI protections that prompts and responses receive. In practice, keep PHI out of `input_schema` property names, `enum` values, `const` values and `pattern` regular expressions, and let it appear only in prompts and responses.